An MCP server that you run yourself is the recommended way to give agents web access on self-hosted Claude Managed Agents whenever search queries and URLs must remain under your control. It takes the place of the built-in `web_search` and `web_fetch` tools. Those built-in tools operate through the inference provider, so the queries and URLs they handle can take session text to the provider's search service and to the sites an agent reads.